**Anatomy of the `psql` calls in a Docker Compose restore**

Each database command after the load in a Docker Compose restore of self-hosted Claude Managed Agents has the same shell: `docker compose exec -T postgres sh -c '...'`, run from the old Compose directory. Type `$POSTGRES_USER` and `$POSTGRES_DB` literally, because the container sets them. What varies is the database after `-d` and how the SQL arrives.

The rename is the one call that targets `postgres`. It passes two `-c` statements: the current database gains `_upgraded`, and the restored one takes the freed name.

```bash
docker compose exec -T postgres sh -c 'psql -U "$POSTGRES_USER" -d postgres \
    -c "ALTER DATABASE $POSTGRES_DB RENAME TO ${POSTGRES_DB}_upgraded" \
    -c "ALTER DATABASE ${POSTGRES_DB}_restored RENAME TO $POSTGRES_DB"'
```

From here, `$POSTGRES_DB` is the restored data. The next call refreshes PostgreSQL's query-planning statistics:

```bash
docker compose exec -T postgres sh -c 'psql -U "$POSTGRES_USER" -d "$POSTGRES_DB" -c ANALYZE'
```

The third call pipes its SQL in from `echo`. It deletes the restored key that signs workers' tokens, so the server makes a new one at startup. Run it if you replaced that key after taking the backup.

```bash
echo "DELETE FROM store_config WHERE key = 'worker_token_key';" \
  | docker compose exec -T postgres sh -c 'psql -U "$POSTGRES_USER" -d "$POSTGRES_DB"'
```

The last call returns output that you need to save: the IDs of the scheduled deployments that it paused. It applies to backups taken on 0.20.0 or later.

```bash
docker compose exec -T postgres sh -c 'psql -U "$POSTGRES_USER" -d "$POSTGRES_DB" \
    -c "UPDATE deployments SET paused = TRUE, next_run_at = NULL WHERE archived_at IS NULL AND NOT paused RETURNING id"'
```